A coding tutor app routes requests to different Claude models depending on the exercise. Its developer wants generated code to flow into the editor as it is written and needs to know which models in the router allow that.

Fine-grained tool streaming on the Claude API delivers tool input without server-side buffering or JSON validation. It is supported on these models:

- Fable: `claude-fable-5-2`, `claude-fable-5-1`, `claude-fable-5`
- Mythos: `claude-mythos-5-2`, `claude-mythos-5-1`, `claude-mythos-5`, `claude-mythos-preview`
- Opus: `claude-opus-5-6`, `claude-opus-5-5`, `claude-opus-5`, `claude-opus-4-8`, `claude-opus-4-7`, `claude-opus-4-6`, `claude-opus-4-5-20251101`
- Sonnet: `claude-sonnet-5-6`, `claude-sonnet-5-5`, `claude-sonnet-5`, `claude-sonnet-4-6`
- Haiku: `claude-haiku-5-5`, `claude-haiku-4-5-20251001`

The developer compares the router's model IDs with this list. For supported models, they set `eager_input_streaming` to `true` on the user-defined tool that writes code and enable streaming on the request, so fragments arrive from the moment the parameter starts.